Code w/ Claude 2026 Tokyo ran its sessions primarily in English, with some presented in Japanese and marked as such on the agenda. Live simultaneous interpretation was available in both directions throughout the event. Office hours, which attendees signed up for in advance, were held in English.